**Usage fields in a correctly cached multi-turn Claude conversation**

`input_tokens`, `cache_creation_input_tokens` and `cache_read_input_tokens` are usage fields in a Claude Messages API response. When multi-turn prompt caching is set up properly, with `cache_control` on the final block of the final message each turn, they report the following:

- `input_tokens`: the tokens in the new user message, a minimal number
- `cache_creation_input_tokens`: the tokens in the new assistant and user turns
- `cache_read_input_tokens`: the tokens in the conversation up to the previous turn

With the Python SDK, this line prints the usage of a `response` returned by `client.messages.create`:

```python
print(response.usage.model_dump_json())
```